**I'm scripting removal of the Claude Science desktop app on Windows and saw a `--purge` option. Sounds like a tidier uninstall, so should I add it?**

Only add it if you intend to destroy the member's work. For the now-closed Claude Science desktop app on Windows, this command removes the program and also permanently deletes the member's data and `%LOCALAPPDATA%\ClaudeScience`:

```
claude-science uninstall --purge
```

To remove the app while preserving work, leave the flag out of your script:

```
claude-science uninstall
```

That form takes away the program and sandbox state and keeps the data directory and `%LOCALAPPDATA%\ClaudeScience`. Which data folder `--purge` deletes differs between version 0.1.72 and earlier and version 0.1.73 and later.